# Design note: where our Claude Code configuration lives

**Context.** Our monorepo has many packages, and we need to decide which Claude Code files hold shared instructions, exclusions, and read restrictions.

**Instructions.** Per-directory `CLAUDE.md` files and path-scoped rules can each direct instructions at part of the tree, differing in where they are stored and when they load. Our cross-cutting conventions touch paths scattered over many packages, and we want them in one location. They will be path-scoped rules in `.claude/rules/` at the repository root. Such a rule loads on demand, for instance once Claude applies the Read, Write, or Edit tool to a file matching its `paths:` glob.

**Exclusions.** The `claudeMdExcludes` setting prevents matching CLAUDE.md files from loading. It is accepted at four settings scopes: user, project, local, and managed. Because its arrays merge across scopes, we will commit team defaults at project level and let individuals add local overrides. One limit applies: a managed CLAUDE.md deployed by the organization isn't skipped by a matching pattern, regardless of the scope that sets it.

**Read restrictions.** `Read` rules in `permissions.deny` block Claude from opening files. We considered two shared placements.

- *Committed `.claude/settings.json`.* This reaches everyone working in the repository. A root copy serves sessions started at the root. Sessions started in subdirectories need the rules in each package's `.claude/`, as parent directories don't pass this file down.
- *Managed settings.* Rules set here are enforced for everyone in every session, and neither user nor project settings can override them.

**Decision.** Repository-specific rules get committed at the root and in each package. Rules that must hold in all sessions go in managed settings.